**Advisor tool pairings that Claude Fable 5.2 rejects**

The advisor tool (beta) pairs an executor, the model handling the request, with an advisor model that it consults, and it requires the advisor to be at least as capable as the executor. For a Claude Fable 5.2 or Claude Mythos 5.2 executor, only two advisors qualify: Claude Fable 5.2 and Claude Mythos 5.2. Every other choice returns a 400 `invalid_request_error`. That includes the immediate predecessors, Claude Fable 5.1 and Claude Mythos 5.1.